A city parking operator is building a tool that answers citation appeals, and its developer wants one place to see how each Claude API capability fits the company's data agreement with Anthropic.

Anthropic's feature eligibility tables provide that view. They rate features against three arrangements: legacy zero data retention (Legacy ZDR), Enterprise Frontier Safeguards ZDR (EFS ZDR, in beta) and HIPAA readiness. Features are grouped the way the Features overview groups them, so she finds the group, then the row, then the column for her arrangement. Every eligibility cell reads "Yes", "Yes (qualified)" or "No".

In the platform features table, one column covers both ZDR arrangements and another covers HIPAA. Fast mode reads "Yes" in both, the advisor tool reads "Yes" for ZDR and "No" for HIPAA, and batch processing reads "No" in both, with 29-day retention noted under Details.